The `models/` folder is one of the outputs of a Binder Gauntlet run, as described in the guide for the binder-gauntlet skill in Anthropic's anthropics/life-sciences repository. It holds one PDB or mmCIF file per miniprotein binder design. Each file shows the designed complex as it came out of the pipeline, with the binder and the target as separate chains. The guide states that these files are design models: "They are not later predictions or experimental structures."